To learn who turned off an Anthropic telemetry destination, a caller or the API, and why the API did so when it was the API, read the read-only `disabled.reason` attribute. `disabled` is one of two nested attributes, the other being `enabled`, that describe whether the destination receives deliveries. Both belong to `state`, which appears on each item of the `anthropic_beta_telemetry_destinations` data source in the Anthropic Terraform provider.